**Worked example: matching a Shopify Liquid project to a Claude plugin**

A developer edits Shopify Liquid templates and wants to know whether the Claude plugin marketplace has a plugin that brings language server support to those files. She writes down three questions and checks them against the entry named Liquid LSP.

Her first question is whether the plugin targets her kind of file. It does, because Shopify Liquid templates are what Liquid LSP is described as serving.

Her second question concerns the kind of integration and what sits behind it. Liquid LSP offers LSP integration, with LSP short for Language Server Protocol. The language server that it relies on is the theme language server of the Shopify CLI, Shopify's command-line interface. She notes that exact component, the Shopify CLI theme language server, so that she can tell a colleague where the plugin's Liquid support comes from.

Her third question is who built the plugin. The entry reads "Made by Shopify", so the plugin comes from the same company whose name is on the templates and on the CLI.

All three answers fit her project. In her notes she records the result in a sentence: Shopify's Liquid LSP plugin, found in the Claude plugin marketplace, connects Liquid templates to LSP features by way of the Shopify CLI theme language server.